Forwarding a support ticket to an agent as a user message also forwards any addresses written in it, and on Claude Managed Agents (beta) those addresses become openable. Something as bare as `example.com/docs` can qualify despite having no `https://`. An address placed in a `user.define_outcome` event's description is accepted as well. A hyperlink that hides its target behind a label like "Contact support" may not be usable. The tool that applies these rules is `web_fetch`, which opens only URLs that have appeared in the session.